The developer of a chess-puzzle explainer has spent weeks hand-tuning how much reasoning room to give Claude Haiku 4.5, with a small number for easy puzzles and a large one for hard ones. He asks whether any Claude model can make that judgment by itself.

Two thinking modes exist across Claude models. Extended thinking is the manual mode found on earlier models such as Claude Haiku 4.5, where the developer supplies `budget_tokens`; his tuning belongs to this mode. Adaptive thinking hands the decision to the model, which works out how much to think while the effort parameter steers it.

Claude Haiku 4.5 has extended thinking only and does not support effort. To stop picking budgets by hand, he would move to a model with adaptive thinking, such as Claude Haiku 5.5, whose default effort on the Claude API is `medium`.